**Q: I'm building a dashboard on top of Claude Managed Agents events and want a column about tool permissions. Which fields should I be looking at?**

Start with `evaluated_permission` and `evaluation`. Both are event fields, and both are tied to permission policies, the Claude Managed Agents feature whose policy types are `always_allow`, `always_ask` and `auto`. One naming trap is worth flagging: `evaluation` can sound like a quality score for the agent's work, but this event field goes with permission policies and sits alongside `evaluated_permission`. Keep the two together in your dashboard's parsing code, and spell them exactly as shown, in lowercase, with the underscore in `evaluated_permission`.